**Q: I started something in Claude Code in my terminal and now I'd like it in the desktop app. Do I lose the context?**

No, the context comes with you. In a session that you started from Claude Code in the CLI (the command-line interface), run this command:

```
/desktop
```

It brings your full session context into the Claude Code desktop app, so you can pick up where you left off there. Anthropic announced the `/desktop` handoff on February 20, 2026, among updates to Claude Code on desktop that let sessions move between desktop, mobile and the CLI.